**How tax-season-organizer reads "best for skill"**

The tax-season-organizer skill in Anthropic's small-business plugin has a set answer for owners whose stored output preference is "best for skill." It tells Claude to use the visual artifact, which is an HTML summary page in the house style. The skill's stated reason is that "this output is a status page over accountant-bound documents," referring to the quarterly estimate or 1099 package prepared for the owner's accountant.